`generated_files` is an array on chat messages returned by the Claude Compliance API's Get chat messages endpoint, which is available to Claude Enterprise organizations. It holds files that the assistant created during the conversation through tool use, such as PDFs, spreadsheets or slide decks. The array typically appears on assistant messages, and it can be `null`.